**`auth.mcp_oauth.mcp_server_url`**

`mcp_server_url`, inside the `auth.mcp_oauth` block, gives the URL of the MCP server that an OAuth credential authenticates against. The Anthropic Terraform provider marks it as a sensitive string on the `anthropic_beta_vault_credential` resource. It cannot be updated in place, so a change to the URL makes Terraform destroy the credential and re-create it.

```terraform
auth = {
  mcp_oauth = {
    mcp_server_url = "https://example-server.modelcontextprotocol.io/sse"
  }
}
```